# Worked example: evaluating a GitHub MCP server with mcp-builder

The mcp-builder skill in Anthropic's anthropics/skills repository documents a four-step workflow for testing an MCP server with its harness, `scripts/evaluation.py`. Its example evaluates a Python server named `github_mcp_server.py`.

**Step 1: write the evaluation file.** `my_evaluation.xml` contains `<qa_pair>` elements, each pairing a question with a single verifiable answer. One of them reads:

```xml
<evaluation>
   <qa_pair>
      <question>Find the user who created the most issues in January 2024. What is their username?</question>
      <answer>alice_developer</answer>
   </qa_pair>
</evaluation>
```

**Step 2: install dependencies and set the key.**

```bash
pip install -r scripts/requirements.txt
export ANTHROPIC_API_KEY=your_api_key
```

**Step 3: run the script against the server.**

```bash
python scripts/evaluation.py \
  -t stdio \
  -c python \
  -a github_mcp_server.py \
  -e GITHUB_TOKEN=ghp_xxx \
  -o github_eval_report.md \
  my_evaluation.xml
```

All three stdio options appear in this command. The `-c` (`--command`) flag says the server is run with `python`; `node` is another example value. The `-a` (`--args`) flag hands that command its argument, the server file. The `-e` (`--env`) flag sets an environment variable in `KEY=VALUE` format, here `GITHUB_TOKEN`. With the stdio transport, the script launches the server process itself. The `-o` (`--output`) flag writes the report to `github_eval_report.md`, whereas omitting it would send the report to stdout.

**Step 4: review the report.** The skill's evaluation guide gives four purposes for reading `github_eval_report.md`: seeing which questions passed and which failed, reading the agent's feedback on the tools, identifying areas for improvement, and iterating on the design of the MCP server.